**Designing a screen for a web-researched answer from Claude**

Picture an answer page with a reference list of search results at the top, ordinary prose below it, inline citations that link to the original web pages, and highlighting on the cited text. This is the typical way an application using Claude on Google Cloud's Vertex AI presents an answer based on a search. The layout is possible because the response structure of Claude's built-in web search tool, with its text blocks, result blocks and citations, was designed for rich display.